**How do I get the PDF and Excel skills on self-hosted Claude Managed Agents?**

*New to this. My agent definition lists the ready-made `pdf` and `xlsx` skills, and our self-hosted server won't accept it. Is there any way to still use them?*

Yes, by uploading them yourself. The prebuilt skills are `docx`, `pdf`, `pptx`, and `xlsx`, and a self-hosted Claude Managed Agents server refuses any agent that names one of them in its prebuilt form.

The source for these skills is published at https://github.com/anthropics/skills. Take the source of each skill that you need, here `pdf` and `xlsx`, and upload it to your server as a custom skill. Then have your agent use those custom skills in place of the prebuilt ones.